The consensus estimates table opens page 2 of the S&P Global earnings-preview-beta report template (anthropics/financial-services). It has four columns: Metric, Consensus, Our Estimate and y/y Change. The standard rows are Revenue, Diluted EPS, Gross Margin and Operating Income, and the Gross Margin change is given in basis points. Below them go 2-3 company-specific KPIs, with comp sales, eComm growth and membership revenue offered as examples. The line under the table reads "Source: Kensho, S&P Capital IQ".